# Questions and answers: SharePoint write features in Claude Desktop 19.9903.0

These answers concern the local Microsoft 365 connector.

**Why do devices show SharePoint tools that nobody enabled?**
Claude Desktop 19.9903.0 added write tools under Microsoft Graph scopes that a connector entry may already list. `Files.ReadWrite.All` brings `sharepoint_create_sharing_link`. `Sites.ReadWrite.All` brings `sharepoint_create_list_item`, `sharepoint_update_list_item`, and `sharepoint_delete_list_item`. Updating the device makes them appear.

**Does Claude ask before using them?**
Not in the Claude tab if the entry's `toolPolicy` maps `"*"` to `"allow"`. An administrator who wants a tool off sets it to `"blocked"` ahead of the update.

**Who can open a sharing link that Claude creates?**
Only signed-in members of the organization. Links are view-only unless the user requests an edit link, and Microsoft 365 rejects any link that tenant or site sharing settings forbid.

**Can Claude upload a file from my computer?**
Yes, from 19.9903.0, up to 7 MB. Claude passes the path to `sharepoint_upload_file` or `sharepoint_update_file`, and Claude Desktop sends the content to SharePoint or OneDrive. Eligible files are those in the session's folders and, in a task, those you attached.

**Where does that not work?**
It is unavailable in Code sessions on an SSH host and in a HIPAA-ready organization on the Enterprise Admin Console. In WSL, a Code session needs Claude Desktop 20.24353.0 or later.

**Why was my `.env` file refused?**
Claude Desktop declines to send by path any file named like a credential file, and any file under a `Read` deny rule. That check is limited to saving by path, so it doesn't stop Claude from writing content it has already read into the call.